**Team chat transcript: "It's one product, so one label, right?"**

*The team runs a call-center tool on Claude Platform and offers its customers (end customers) Enterprise Frontier Safeguards (EFS).*

**Priya:** The follow-up chat ships next sprint. Our call recap is already classified non-promptable, so I assume the chat inherits that.

**Tomás:** It doesn't. Each offering inside a product gets its own classification. With a fixed recap and an open chat, the chat is promptable even though the recap isn't.

**Priya:** Remind me what tips it over?

**Tomás:** Promptable means end customers can give Claude open-ended instructions and also get open-ended output. If the product reliably limits and enforces either side, it's non-promptable. In the recap we write all the instructions. In the chat people type what they like and get whatever they ask for.

**Priya:** Can we ship and update the classification afterward?

**Tomás:** No, we classify again before the change. A new chat box is a trigger, along with a custom instructions field or an API. So is showing Claude's output where we used to show only our own data, letting people edit or extend a result by prompting, and accepting a new kind of content such as links or file uploads.

**Priya:** Why is it such a big deal for us in particular?

**Tomás:** The distinction matters most in three situations, and we're in two: our product uses Claude in more than one way, and we plan to change what end customers can enter or see. The third is wanting to serve end customers who aren't eligible for EFS or for zero data retention (ZDR), which is offered on certain models.